While a rollout is still in progress, or an old pod is still listed, it's too early to test whether a Helm-deployed Claude Enterprise MCP tunnel goes through your HTTP forward proxy. Hold off until the rollout is over and `kubectl -n mcp-tunnel get pods -l app.kubernetes.io/component=gateway` returns no old pod. Then work through the listed pods one at a time, putting each name in place of `<pod>` in the `doctor` check:

```bash
kubectl -n mcp-tunnel exec <pod> -c tunnel-client -- \
  /tunnel-client doctor --config /etc/tunnel-client/config/tunnel-client-config.yaml
```